The Find step of `/claude-api preserved-thinking-migration`, a `claude-api` skill subcommand, locates prefix edits in your code. The prefix is the `system` prompt, `tools`, and messages before a `thinking` block, which preserved thinking on the Claude API requires to stay unchanged. Find captures a few multi-turn sessions from your own integration, diffs consecutive requests within them, and produces a list of each place where the code edits that prefix.